`agent_with_overrides` affects one thing in Claude Managed Agents (beta): the session being created by that request. The stored agent resource keeps its configuration, and no additional agent version is produced. Any other session that references the same agent behaves as it would have without the override. For example, clearing `system` for one session removes the system prompt from that session, while the next session created with the plain agent ID still gets the agent's prompt.